When someone asks a business owner whether a new skill paid off, the answer the owner repeats is a figure such as "Two hours every Monday". Anthropic's Small Business plugin considers that number worth keeping, so it advises Claude to ask directly how long the task takes by hand. The answer goes on the Time line, described as the ROI number, in the checklist found in `reference/capture.md` of the plugin's `build-agent` skill.